The `build-zoom-virtual-agent` skill in the partner-built Zoom plugin for Claude (anthropics/knowledge-work-plugins) describes a common lifecycle pattern for Zoom Virtual Agent in six steps:

1. Configure a campaign or entry ID in Virtual Agent admin.
2. Initialize the SDK in a web or WebView container.
3. Wait for readiness before calling APIs.
4. Register bridge handlers when native orchestration is needed.
5. Handle the conversation lifecycle and UI state.
6. End the chat and clean up listeners.

Step 4 is conditional and applies only to integrations that need native orchestration.